Among its tools, the Risotto plugin for Claude has one for knowledge search and three for looking up departments and people. `search_knowledge` searches the knowledge base. For lookups, `list_departments` covers departments, while `find_users` and `get_user_profile` cover users. The plugin's Claude marketplace listing names all four.